**Three values the gateway operator is waiting for**

Elif gets a message from the engineer building her bakery chain's gateway: he needs to know who issues Claude's tokens, where to find the keys for verifying them, and the string that identifies their organization. She starts piecing the last one together by hand from an example.

She doesn't have to. For Claude Tag's Federated agent access, the feature that lets Claude prove its identity to your systems with short-lived signed tokens, the console shows all three with copy buttons:

- the issuer
- the signing-key location
- the organization's **Subject prefix**, which has the form `wimse://identity.anthropic.com/org/<your organization ID>/agent/`

Elif copies each value and sends it on. The setup page for each connection type (gateway, AWS role, Google Cloud identity, or authorization server) says where the values go.